Every result row in a Claude eval hill-climb records which `model` ran and the `usage` it consumed, and those two fields are enough to price the row. Computing `model` × `usage` per row is the route taken if the full report viewer is not available on disk; if the viewer is present, it does the derivation instead. Either way the outcome is `cost_usd`, the figure that feeds the status table's money columns, `spend` and `$/run`, in the `/claude-api hillclimb` loop.